**Fewer interruptions and a smaller reach are separate settings**

Priya maintains a monorepo and wants two things from Claude Code: fewer interruptions, and confidence that a shell command can't touch more than it should. She has been hunting for one switch that does both.

Claude Code splits these into separate controls. A permission mode, such as Manual (`default`), `plan` or `auto`, decides whether Claude asks before it takes an action. The built-in Bash sandbox and outer isolation boundaries, such as a container or VM, decide what an action can reach once it is running.

Priya therefore makes two choices. She picks the mode with the `--permission-mode` flag to set how often she is asked. She then picks the isolation, for example by running `/sandbox` on macOS, Linux or WSL2, to limit what approved commands can reach.